Sizing a rooftop solar array takes some reasoning, so an installer's quoting tool reserves a set number of tokens for it on Claude Opus 4.6. The Python call looks like this:

```python
client.messages.create(
    model="claude-opus-4-6",
    max_tokens=16000,
    thinking={"type": "enabled", "budget_tokens": 10000},
    messages=[{"role": "user", "content": "..."}],
)
```

That reservation is a thinking budget, and Claude Opus 5.6 doesn't accept one: `thinking: {"type": "enabled", "budget_tokens": N}` fails with a 400 error. Effort levels take its place. An effort level, set in `output_config`, controls how much the model thinks and is one of `low`, `medium`, `high`, `xhigh` or `max`.

```python
client.messages.create(
    model="claude-opus-5-6",
    max_tokens=16000,
    thinking={"type": "adaptive"},
    output_config={"effort": "medium"},
    messages=[{"role": "user", "content": "..."}],
)
```

`medium` is a starting point rather than a conversion of 10,000 tokens. Test several levels on real quotes before settling on one.